**Troubleshooting: automatic prompt caching returns a 400 or does nothing**

This entry covers the Claude Messages API when `cache_control` is set at the top level of the request, which is called automatic caching. An explicit breakpoint means a `cache_control` field placed on an individual content block. TTL is the cache entry's time to live.

**Symptom: a 400 error.** Check three causes.

* *The platform is Amazon Bedrock (`bedrock-runtime`).* It is the only platform without automatic caching, and it rejects the top-level field. Remove the field and mark content blocks with explicit breakpoints.
* *All slots are taken.* There are 4 breakpoint slots, and automatic caching needs one. With 4 explicit breakpoints already in the request, none is free. Drop one explicit breakpoint or drop the top-level field.
* *TTLs disagree on the final block.* If the last block has its own `cache_control` with a TTL different from the top-level one, the API refuses the request. For example, a top-level `{ "type": "ephemeral", "ttl": "1h" }` conflicts with a 5-minute marker on the last block. Make the two match or remove one.

**Symptom: adding the top-level field changed nothing.** When the last block already carries an explicit `cache_control` with the same TTL, automatic caching is a no-op. This is expected and raises no error.

**Symptom: the cached prefix ends earlier than expected, or nothing is cached.** If the last block is not an eligible target for the automatic breakpoint, the system steps backward, silently, to the nearest eligible block. When it finds none, it skips caching. Minimum token thresholds also apply to automatic caching, exactly as they do to explicit breakpoints.